Before a one-off run of Claude Code, a consultant wants to add a few formatting instructions. She wants Claude to remain a coding assistant, and she wants nothing left behind for tomorrow's sessions.

The `append-system-prompt` flag fits. It is only additive: it adds instructions to the original system prompt without modifying Claude's role. It is passed at invocation time and applies only to that invocation, rather than persisting as a file across sessions. There is a cost to plan for. The appended text increases input tokens, though prompt caching reduces that cost after the first request in a session. If she instructs Claude to use a more verbose or longer style, output tokens rise as well. She passes the flag on this run and leaves it off the next.